An engineering manager named Fatima wants a ranked list of the most valuable large projects for her group before planning week. She types the command a colleague mentioned into Claude Code and gets this message in place of a run:

```text
Ask your admin to turn on /big-bets
```

Her company is on a Team plan, where this message means that a setting in the organization has to be switched on. `/big-bets` is the Claude Code command that finds and ranks large jobs by how much money they could make or save, and it is in public beta on some plans.

The fix belongs to an Owner of the organization. Fatima asks one to open **Organization settings > Claude Code** at https://claude.ai/admin-settings/claude-code and turn on the **Big bets** toggle. The command remains unavailable in organizations with the HIPAA configuration.